`{"type": "always_ask"}` is the permission policy value that makes each tool call wait for your approval in Claude Managed Agents (beta). Placed in `default_config.permission_policy` of the `agent_toolset_20260401` entry, it applies to every tool in the agent toolset. This Python SDK call creates a coding agent on `claude-opus-5-6` configured that way:

```python
agent = client.beta.agents.create(
    name="Coding Assistant",
    model="claude-opus-5-6",
    tools=[
        {
            "type": "agent_toolset_20260401",
            "default_config": {
                "permission_policy": {"type": "always_ask"},
            },
        },
    ],
)
```